The only lawyer at a small manufacturer wants a spreadsheet comparing her distribution agreements. She knows her questions (who the counterparty is, when the term started, whether the agreement can be assigned) but has never written a structured column definition.

She doesn't have to. The tabular-review skill in the corporate-legal plugin of Anthropic's claude-for-legal repository offers two paths to a schema, the typed list of columns for the review. She can pick a template from the skill's `references/` folder, where the M&A diligence standard is the default:

```
/corporate-legal:tabular-review --template ma-diligence
```

Or she can describe her columns in natural language, and the skill has Claude structure them into the typed schema. Since her questions are already clear in her head, the second path lets her state them in ordinary sentences.